**Returning tool output to Claude: the tool result block**

In tool use on the Claude API, a tool is a function that your application describes to Claude, and a tool call is Claude's request to run it. Claude expresses that request as a tool use block in its response. Running the function is your application's job: your code executes it and sends the outcome back, and Claude then writes a final message that works the result into a natural answer for the user.

The vehicle for that outcome is the tool result block, a content block whose `type` is `"tool_result"`. It travels inside a user message and reports to Claude what happened when the tool was executed. Three properties carry the report:

- `tool_use_id` ties the result to its request. Its value must equal the `id` of the tool use block that it answers.
- `content` holds whatever the tool produced, serialized as a string.
- `is_error` is True when an error occurred while the tool was running and False when the run succeeded.

Suppose a user asks for the current time, Claude requests a date and time tool, and the function returns 12:47:13. Written as a Python dictionary, with `tool_use` holding Claude's tool use block, the result looks like this:

```python
{
    "type": "tool_result",
    "tool_use_id": tool_use.id,
    "content": "12:47:13",
    "is_error": False
}
```

Once this block reaches Claude in the follow-up request, Claude has the real-time information that it asked for and can tell the user the time in ordinary language.